A dental-appointment reminder service runs its background workers on a platform that hands each one a signed identity token. The developer would like Claude Platform to accept those tokens and wonders where to declare who signs them.

In Workload Identity Federation (WIF), that declaration is a federation issuer. It registers an OIDC identity provider with the organization and receives an ID that starts with `fdis_`. The Admin API creates one from three values: a `name`, the provider's `issuer_url`, and `jwks`, which controls how Anthropic fetches the provider's signing keys. The request needs an OAuth token with the `org:admin` scope. This Python SDK example uses a placeholder URL:

```python
client = anthropic.Anthropic()

issuer = client.organization.federation.issuers.create(
    name="reminder-workers",
    issuer_url="https://idp.example.com",
    jwks={"type": "discovery"},
)

print(f"id: {issuer.id}")
```

A separate federation rule then binds the issuer to a service account.